On Python 3.9, `pip` keeps resolving the last 0.x release of the `anthropic` Python SDK, because 1.x requires at least Python 3.10. A project planning the upgrade therefore needs to learn where it still commits to the older interpreter. The commitment can sit in a `Dockerfile`, a `.python-version` file, `noxfile.py`, `tox.ini`, CI config or a manifest. Five search strings locate it: `3.9`, `py39`, `python-version`, `python_requires` and `requires-python`.